# Interview transcript: "How would you stream an agent's reply?"

*A mock technical interview about Claude Managed Agents event deltas, the beta feature that previews agent text while the model generates it.*

**Interviewer:** You have working Messages API streaming code. Can you point it at a Managed Agents session?

**Candidate:** Not unchanged. That code waits for `content_block_delta` and for start and stop events around each content block. A Managed Agents preview deliberately looks different: one `event_start`, then nothing but `event_delta` events whose delta type is `content_delta`. The previewed event gets no stop event of its own.

**Interviewer:** Walk me through a turn that goes well, with `agent.message` previews enabled.

**Candidate:** `session.status_running` opens it, once. For every model request I then see `span.model_request_start`, the `event_start`, an `event_delta` for each text fragment, the buffered `agent.message`, and `span.model_request_end`.

**Interviewer:** How do you tie the fragments to the final message?

**Candidate:** One value runs through them. The `id` inside `event_start.event` equals each delta's `event_id` and the buffered message's `id`. After the buffered message, that connection sends nothing more for the `id`.

**Interviewer:** Would you write the accumulator yourself?

**Candidate:** Only for custom bookkeeping. Every SDK with event delta support has a helper that manages `index`, spelled `Index` in C# and Go. The alternative is a temporary map over the generated event types, reconciled for each model request, and that is possible in any language.

**Interviewer:** Could you save the accumulated text as the reply?

**Candidate:** No. Deltas might be shed under load, which leaves only a prefix of the block's text. I would save the buffered `agent.message` content.